A service desk manager oversees people with very different jobs. One handles updates, another builds reports, and a third helps users by taking over their screens remotely. Before proposing an AI connection to their endpoint console, he wants to know whether it reaches all of those areas or only one.

The official Automox MCP server for Claude organizes its 133 MCP tools into 18 domains, meaning subject areas of the Automox environment. Its Claude marketplace listing names ten of them: devices, policies, patches, groups, webhooks, worklets, vulnerability sync, audit, reports and Splashtop remote control. The listing ends that list with "and more," so the ten are part of the 18 and not the full set. For this manager, patches, reports and Splashtop remote control match his three team members' work.